Scaling a dish from four servings to sixty takes a catering app several Claude API turns. One turn multiplies the quantities, another turns the list into CSV for the kitchen, and a third finds each ingredient's supplier by its product code.

None of those steps needs the model. Arithmetic the application can do, a format conversion and a lookup by key all run in ordinary code with no model call. Removing them matters because the number of calls is often the dominant part of a multi-turn agent's wait, and each call pays its own time to first token.

The developer can move the multiplication, the CSV export and the supplier lookup into the application, leaving Claude the steps that do need it, such as suggesting a substitution. As with any change to the agent loop, the result should be checked on an eval.